**What makes a good one-off recap prompt for Claude Tag?**

*I figured the best approach was to leave it wide open, just "summarize everything," and let Claude decide what matters. Is there a better way to ask in Slack?*

A bounded request is the better approach. Good one-off prompts for Claude Tag limit the work by a time window, a single thread, or a grouping, and that limit brings the summary back in a shape you can check. These three examples show each kind:

```text
@Claude catch me up on this channel since Monday.
@Claude what got decided in this thread, and what's still open?
@Claude summarize what I missed last week, grouped by topic.
```

The first sets a time window, the second sticks to one thread, and the third asks for a grouping. Send whichever matches your situation as its own Slack message.